**The question that took longer than the engineering**

Replacing "how do we responsibly improve the current product?" with "how do we responsibly rebuild it for a different future?" took one company's teams more time than the technical work of its rebuild. The cause given is a natural wish to protect quality and to go on improving what works. This is the first of five lessons from monday.com's move to an agent-first product, which its team states as "The mental model is harder to change than the technology."